An IAM role, keys in the environment or a profile chosen by `AWS_PROFILE` can all sign requests from the `ant` CLI to the Claude Platform on AWS gateway, because the CLI relies on the AWS default credential chain. What remains is naming a region and a workspace. If `--aws-region` is absent, `ant` reads `AWS_REGION` and after that `AWS_DEFAULT_REGION`. The workspace is given by `--aws-workspace-id` or by `ANTHROPIC_AWS_WORKSPACE_ID`:

```sh
export AWS_REGION=us-east-1
export ANTHROPIC_AWS_WORKSPACE_ID=wrkspc_...
ant models list
```